**What deserves a comment in the Anthropic Ruby SDK**

Too much documentation of obvious code gets flagged in review on the Anthropic Ruby SDK, as a finding in its own right. A comment earns its place by explaining something hard to see: why the wire format demands a step, which invariant holds, or what qualifies an entry for a lookup table. Retelling history or paraphrasing code does not qualify. Parameter docs use the form "Defaults to `ENV["…"]`, otherwise …" and leave internals out. After a rebrand, error strings, env vars and identifiers stay untouched, and prose uses the product names in the public docs. These rules come from the repository's CLAUDE.md.